# Timeline of a Local Zoom App Development Session

This sequence follows the common workflow in the Zoom Apps SDK Debugging Guide, part of the Zoom plugin for Claude in Anthropic's knowledge-work-plugins repository. It assumes the free tier of ngrok, the tool that tunnels HTTPS traffic to a local server.

**First, two terminals start.**

```bash
# Terminal 1: Start server
npm run dev

# Terminal 2: Start ngrok
ngrok http 3000
```

**Next, the developer copies the ngrok URL.** Free URLs change with every restart, so a fresh tunnel has a new `https://xxxxx.ngrok.io` address.

**Then Zoom Marketplace is updated, if the URL changed.** The app's Feature tab at marketplace.zoom.us holds the four values that must be changed each time. The Home URL and the OAuth Allow List each take the full ngrok URL. The Redirect URL for OAuth takes that URL with `/auth` appended. The Domain Allow List takes `xxxxx.ngrok.io` with the protocol left off. The same tab has an optional Share URL, which is also set to the ngrok URL.

**After that, the app is launched.** The developer opens the Zoom client and clicks the app, either in the sidebar or during a meeting.

**Last, the traffic is reviewed.** Request logs appear in ngrok's request inspector, a local web UI. Every HTTP request to the tunnel shows up there along with its request and response headers and bodies, and a failed request can be replayed. For debugging OAuth redirects and API calls, the guide describes the inspector as invaluable.